**Worked example: three end customers on one Amazon Bedrock EFS platform**

A software company serves Claude to its customers through Amazon Bedrock. Anthropic has approved its application to offer Enterprise Frontier Safeguards (EFS), which keeps retained prompts and responses in customer-controlled storage.

First, the company disables EFS and Enterprise Data Controls for its AWS account. Doing so stops the account from inheriting either program if the parent AWS Organization enrolls.

```bash
aws bedrock put-trusted-access-program-account-enrollment \
  --program-identifier anthropic-efs \
  --opt-in disabled \
  --region us-east-1

aws bedrock put-trusted-access-program-account-enrollment \
  --program-identifier anthropic-edc \
  --opt-in disabled \
  --region us-east-1
```

Next it opts the account in to the platform program:

```bash
aws bedrock put-trusted-access-program-account-enrollment \
  --program-identifier anthropic-efs-platform \
  --opt-in enabled \
  --region us-east-1
```

The company then considers three end customers. For the eligible ones, it decides who holds the S3 bucket and KMS key, knowing the holder also takes on Safety Case review.

| End customer | Eligible | Holds bucket and key | Data location | Safety Case reviewer |
| --- | --- | --- | --- | --- |
| A | Yes | The platform | Platform's bucket | The platform |
| B | Yes | Customer B | B's bucket | Customer B |
| C | No | Not applicable | Amazon's storage | Amazon |

Customers A and B each receive a Bedrock project of their own. Both projects sit in the platform's AWS account, even though B holds its own bucket and key. Each project is linked to a separate user profile in the platform's Anthropic organization. Since a user profile identifies the end customer to Anthropic, an issue with A can be isolated from B and from any other end customer.